Before leaving for the evening, Mei, a build engineer, wants to start an agent that tidies up a helper module. She will not be around to approve each step, so reading files and saving changes should be cleared in advance.

Two options of the Claude Agent SDK's `query` function cover this. `allowedTools` in TypeScript, or `allowed_tools` in Python's `ClaudeAgentOptions`, pre-approves the tools it lists, such as `Read` and `Glob`. The permission mode `acceptEdits` auto-approves file edits. It is written `permissionMode: "acceptEdits"` in TypeScript and `permission_mode="acceptEdits"` in Python.

```python
from claude_agent_sdk import ClaudeAgentOptions

options = ClaudeAgentOptions(
    allowed_tools=["Read", "Glob"],  # Auto-approve these tools
    permission_mode="acceptEdits",  # Auto-approve file edits
)
```

The TypeScript equivalent is passed inside the object given to `query`:

```typescript
options: {
  allowedTools: ["Read", "Glob"], // Auto-approve these tools
  permissionMode: "acceptEdits" // Auto-approve file edits
}
```

Mei sets both, because one names the tools and the other approves the edits.